**Listing batches with AWS credentials**

A team holding an AWS access key ID, secret access key and session token can list its Message Batches with a SigV4-signed curl request. The workspace is named in the `anthropic-workspace-id` header, and the region appears in both the host and the signing string:

```bash
curl https://aws-external-anthropic.$AWS_REGION.api.aws/v1/messages/batches \
    -H 'anthropic-version: 2026-10-21' \
    --aws-sigv4 "aws:amz:$AWS_REGION:aws-external-anthropic" \
    --user "$AWS_ACCESS_KEY_ID:$AWS_SECRET_ACCESS_KEY" \
    -H "x-amz-security-token: $AWS_SESSION_TOKEN" \
    -H "anthropic-workspace-id: $ANTHROPIC_AWS_WORKSPACE_ID"
```

This is the Claude Platform on AWS form of List Message Batches, an endpoint in the beta API reference.